**I'm building a web app on Zoom's UI Toolkit, and I assumed I could just create the auth token in the browser with my SDK secret. That's fine, isn't it?**

No. The must-remember rules in the ui-toolkit/web skill, from the partner-built Zoom plugin in anthropics/knowledge-work-plugins, rule that out twice. They say to always generate the JWT for the Zoom Video SDK UI Toolkit server-side, and never to expose the SDK secret client-side.

The JWT is the authentication token that the toolkit's session config takes in its `videoSDKJWT` field. Your server should create that token, and the SDK secret should stay out of anything that runs in the browser. The skill lists Zoom's videosdk-auth-endpoint-sample repository as a Node.js JWT sample.